Code that calls the legacy model Claude Opus 5 through the Claude API passes `claude-opus-5`, and that string has to change when the same workload moves to Bedrock, because Bedrock uses a prefixed ID. Which prefix applies depends on the Bedrock option in use. A developer on Amazon Bedrock (bedrock-runtime) puts `global.anthropic.` in front and gets `global.anthropic.claude-opus-5`. On Amazon Bedrock itself, the prefix is just `anthropic.`, giving the model ID `anthropic.claude-opus-5`.